Porting a workspace-provisioning tool from Go to Java, a developer at an airline crew-rostering vendor copies `ExternalKeyID` across and finds that the name doesn't match. The Admin API fields that create an Enterprise Frontier Safeguards (EFS) workspace on Claude Platform are spelled differently across SDK languages.

| API field | Java | PHP | C# and Go |
| --- | --- | --- | --- |
| `safeguards_storage` | `safeguardsStorage` | `safeguardsStorage` | `SafeguardsStorage` |
| `transcripts_storage` | `transcriptsStorage` | `transcriptsStorage` | `TranscriptsStorage` |
| `external_key_id` | `externalKeyId` | `externalKeyID` | `ExternalKeyID` |

In Java, the developer uses `safeguardsStorage`, `transcriptsStorage` and `externalKeyId`. The key field is the easy one to get wrong, because Java ends it with `Id` and PHP with `ID`. Both storage fields must name the same bucket, or Transcripts and Safety Cases might not arrive. The key field is set only for a customer-managed key, and attaching one is permanent.